**I'm writing a parser for browser actions in Claude's beta Messages API. What does one of these calls look like, and can I tell who issued it?**

Each browser action call is a tool use block with `type: "tool_use"`, an `id` string matching `^[a-zA-Z0-9_-]+$`, an `input` object for the action, a `name` such as `"scroll"` or `"switch_tab"`, and `toolset_name: "browser"`. An optional `caller` field answers the second part of the question: it says which party invoked the call, either the model directly or a server tool acting on its behalf. Here is a block with an illustrative `id` and no `caller`:

```json
{
  "type": "tool_use",
  "id": "call_42",
  "name": "scroll",
  "toolset_name": "browser",
  "input": {
    "scroll_direction": "up",
    "target": { "type": "coordinate", "x": 300, "y": 200 }
  }
}
```